**Memo to a finance partner: reading Claude Code cost data**

You asked how the monthly Claude Code figures are built. They come from the Claude Code Analytics API, part of the Admin API, which reports one day at a time. Four points affect how you should read them.

**The money is estimated and expressed in cents.** Each record has a `model_breakdown` array with one entry per Claude model used. An entry looks like this:

```json
{
  "model": "claude-opus-5-6",
  "tokens": {
    "input": 100000,
    "output": 35000,
    "cache_read": 10000,
    "cache_creation": 5000
  },
  "estimated_cost": {
    "currency": "USD",
    "amount": 113
  }
}
```

That `amount` of 113 is one dollar and thirteen cents. `currency` never holds anything other than `USD`.

**Token counts sit beside the cost.** For each model you get `input` and `output` counts and two cache-related counts, `cache_read` and `cache_creation`. If someone also used `claude-opus-5`, it has an entry of its own with separate counts.

**One person can occupy several rows.** A record describes one combination of dimension values, such as the terminal used or whether the session was remote. If a developer has one record costing 113 and another costing 240 on the same date, that developer's day comes to 353 cents, or $3.53. Reading only the first row understates it.

**The scope is our Claude Console organization.** Every record describes usage authenticated against that organization. This holds for both values of `customer_type`, `api` and `subscription`. When someone signs in to Claude Code with a Claude subscription plan such as Pro, Max, Team or Enterprise, that usage is attributed to their claude.ai organization and does not appear in these figures.